**Is the longer cache lifetime free?**

Marcus watches spending for a small agency. A developer proposes making Claude Code remember cached prompts for longer on every machine, and Marcus asks what the catch is.

There is a trade-off. Two Claude Code settings control prompt cache lifetime: `promptCacheTtl` for the main conversation and `subagentPromptCacheTtl` for requests outside it. Setting either to `"1h"` keeps the cache warm across longer breaks, but the API bills each cache write at a higher rate than it does at the five-minute lifetime, `"5m"`.

If nobody has touched these keys, both are unset, and each request gets its default lifetime. Marcus can therefore weigh how long his developers' pauses usually last against the higher write rate before choosing a value. Both keys require Claude Code v2.1.242 or later.